`agent_toolset_20260401` is the `type` value that adds the built-in agent toolset to an agent in Claude Managed Agents. The entry belongs in the `tools` list passed to the beta method `client.beta.agents.create` in the Anthropic Python SDK, and it can sit alongside custom tools. Its `default_config` holds an `enabled` flag and a `permission_policy`, which the MongoDB Atlas cookbook sets to `always_allow`.

```python
{
    "type": "agent_toolset_20260401",
    "default_config": {"enabled": True, "permission_policy": {"type": "always_allow"}},
}
```